For a gardening advice app, a developer has started building a pipeline that invents search queries, downloads pages and trims the results before passing them to Claude. Each stage is more code to maintain.

Web search and web fetch on the Claude API replace that pipeline. Web search lets Claude search the web, and web fetch lets it retrieve page content. Both are server-side tools: they run on Anthropic's infrastructure, unlike user-defined tools, which the application executes itself. The developer only includes the tool definitions, and Claude handles the queries, the fetching and the result processing automatically. These two definitions go in the request's `tools` array:

```json
[
  { "type": "web_search_20260318", "name": "web_search" },
  { "type": "web_fetch_20260318", "name": "web_fetch" }
]
```